**I'm new to this and about to link our organization to a tool that runs on Claude. What might the tool's maker learn about me from Anthropic?**

Under the linked billing terms, Anthropic may share your name, your email, your organization's name, and similar information with the product you link to. Linked billing is the beta feature, announced November 17, 2026, through which a product built on the Claude API bills a customer's usage to that customer's Claude Platform organization. The list is open-ended: name, email and organization name are the items Anthropic names, and "similar information" may be shared as well.